Claude Opus 5.6 and Claude Fable 5.2 play different roles in model selection on Claude Platform. Claude Opus 5.6 is where most workloads should begin. Claude Fable 5.2 is the next step for demanding reasoning and long-horizon agentic work, and also when evals (a team's own tests of model output) on Claude Opus 5.6 at higher effort still fall short. An organization that uses zero data retention should check the data retention requirements before choosing either model.